**Q: What's the cheapest way to keep Claude current on open tabs? I'm thinking of pasting a tab list at the end of each result's text.**

Skip the pasted list and send structured data. With the Claude API's browser use tool (`browser_toolset_20260801`), a `tool_result` that contains both a `text` block and a `browser_state` block (your inventory of open tabs) gets a `Tab Context` footer. The API writes that footer after your text, with a blank line between them, so Claude reads the new state without making a separate `list_tabs` call.

```json
"content": [
  { "type": "text", "text": "Clicked element ref_5." },
  {
    "type": "browser_state",
    "tabs": [
      { "tab_id": "tab-1", "title": "Documentation", "url": "https://example.com/docs", "active": true }
    ]
  }
]
```

Rendering is the API's job, so don't append the footer text yourself. Note that `zoom` results never get the footer.